**Several teammates are following our thread. If I fork it, do I have to tell them where the discussion went?**

Claude handles that for you. After a fork with the `!fork` command in Claude Tag (Claude in Slack), Claude replies in the original thread with a link to the new one. Anyone who has been following along can see where the conversation continued.

The link runs in both directions, because the top-level message that opens the new thread points back to the original thread. This holds whether you fork within the same channel using `@Claude !fork <prompt>` or into another public channel using `@Claude !fork #channel <prompt>`. When a fork can't be set up, nothing is posted in either channel, and only you see Claude's note about it.